# Questions to ask before upgrading a classic project to the new Projects

Classic projects in claude.ai chat and Cowork group conversations and reference files. The new Projects in Claude Code (public beta) add threads that Claude starts and coordinates. Once a Team or Enterprise organization has Projects on, a member can upgrade a classic project that they created, although some, such as shared or archived ones, can't be upgraded.

**Does the upgrade replace my project?**
No. You end up with two. The original is archived, and a new project receives copies of its instructions, files, and memory.

**How do I know whether everything was copied?**
Read `UPGRADE-NOTES.md` in the new project. Anything that was skipped is listed there.

**Can I go back?**
You can click **Restore** on the archived original's page. Restoring leaves the new project in place, and nothing that you added to the new project is copied into the original.

**Will the new project use more of my plan than working in one session?**
Expect to reach your usage limits sooner than with a single session, particularly on a Pro plan. Each running thread is a full session and several can run together. Claude also uses tokens in the project conversation to read reports and choose what comes next, and threads that watch a pull request use the plan too.

**What happens when a thread reaches the limit?**
It waits, and by default it continues by itself once the limit resets. That continued work counts against your next usage window. Adding usage credits to the subscription is the way to get more than the plan includes.